After installing a translation app, a cosmetics merchant notices stiff wording, custom product fields still in the original language, and links between pages that no longer work for search engines. She wonders whether her experience is unusual. Anatole Rozan, co-founder of the Shopify translation platform Reversia, saw the same pattern when he surveyed the options. "The existing translation apps on Shopify had massive gaps," Rozan said. "The translations themselves were literal and low quality, and most apps capped the number of languages you could add." Anthropic's Reversia case study adds two more shortcomings: key content types like metafields and metaobjects often went untranslated entirely, and internal linking for SEO (search engine optimization) was broken or ignored. Merchants knew international expansion was a growth lever, according to the case study, but the tools were not keeping up.